**Code review: a Python downloader for Compliance API Artifact archives**

This function fetches an Artifact's latest version from the Compliance API's Download Code Artifact Content endpoint and extracts the files listed in the archive's index, `files.json`.

```python
def fetch(artifact_id, headers, folder):
    url = f"https://api.anthropic.com/v1/compliance/apps/code/artifacts/{artifact_id}/content"
    r = requests.get(url, headers=headers, params={"multi_file_format": "zip"})
    if r.status_code == 200:
        z = zipfile.ZipFile(io.BytesIO(r.content))
        index = json.loads(z.read(f"{folder}/files.json"))
        return {f["original_path"]: z.read(f["original_path"]) for f in index["files"]}
```

**A `200` does not prove completion.** An error after streaming begins (a compressed file too large once decompressed, for instance) or a time limit hit on a slow connection stops the body early with `200` already sent. A single file without `Content-MD5` shows this only as a transfer aborting before its last chunk. Treat that as failure.

**The body may not be a ZIP.** Read `Content-Disposition: attachment; filename*=utf-8''<name>` (RFC 5987). `<name>` is `{artifact_id}.zip` for an archive and otherwise `{artifact_id}.txt`, whatever the content. `Content-Type` is `application/zip` or the stored MIME type. Responses also carry `Cache-Control: no-store, private`.

**No checksum check.** Compare the body with base64 `Content-MD5` when present: always for a Claude Doc's or Claude Sheet's ZIP, only for uncompressed single files, never for a ZIP of a version's files.

**A missing index needs handling.** A version archive has one top-level folder named for the Artifact, holding `files.json` and `files/` (absent if no file is included). The index is written last, so an unopenable archive or a missing index means incomplete.

**Wrong lookup key.** Use `z.read(f["exported_as"])`. That path is the top-level folder, `files/`, then `original_path`, with names changed where they are unsafe on some operating system. Each entry also offers `sha256` (lowercase hex), `size_bytes` (before compression) and `mime_type`.